External `<img src>` images, such as `<img src="https://external-cdn/…">`, break inside MCP-app widgets. Anthropic's `build-mcp-app` skill traces this to the Content Security Policy (CSP) `img-src` defaults of the sandboxed iframe, combined with the referrer-based hotlink blocking of many CDNs. Its fix is to fetch the image server-side in the MCP tool handler and ship it as a `data:` URL in the tool result payload. For any URL that survives un-inlined, the skill adds `referrerpolicy="no-referrer"` on the `<img>` as a fallback.